`search-discovery`, a skill of the shopping agent in Anthropic's `anthropics/commerce-agents` repository, covers practical details of items bought for someone else. The agent surfaces the practicalities that product attributes carry, namely sizing, batteries, noise and the age marking, where they matter for this recipient. It also reads an age marking against the recipient's age. A mismatched item is either left off the shortlist or shown with the mismatch stated.